`sandbox_egress_restricted` is an error code that the Validate Plugin Marketplace Repository endpoint (`POST /v1/organizations/plugin_marketplaces/validate_repository`) can return with HTTP status 403. The code appears as the value of `error.details.error_code` in the response body. The endpoint, part of the Plugins API for Claude Enterprise organizations, can also return the general HTTP errors that any method of the Claude API can return.